# Code review: a Linux wrapper for headless Claude Code

The script under review launches Claude Code 2.1.111 on Linux. The caller supplies the remaining headless arguments through `"$@"`.

```bash
export CLAUDE_CODE_USE_POWERSHELL_TOOL=1
unset TRACEPARENT TRACESTATE
claude --effort xhigh --output-format stream-json "$@"
```

**Line 1: add a check for `pwsh`.** Setting the variable to `1` was how version 2.1.111 (April 16, 2026) enabled the PowerShell tool on Linux and macOS, but it required `pwsh` on PATH, and the script never verifies that. Windows worked differently in that release: the tool rolled out progressively, and the same variable handled opting in or out.

**Line 2: remove it if these runs should join a trace.** Version 2.1.110 (April 15, 2026) made SDK and headless sessions read `TRACEPARENT` and `TRACESTATE` from the environment for distributed trace linking. Unsetting them leaves the session with nothing to read.

**Line 3: confirm the model.** The `xhigh` effort level, placed between `high` and `max`, was added in 2.1.111 for Claude Opus 4.7. Other models fell back to `high` in that release, so the flag gives the intended level only when the run uses Opus 4.7. Besides `--effort`, the level was reachable through `/effort` and the model picker.

**Line 3: read the init event.** With `--output-format stream-json`, 2.1.111 included `plugin_errors` on the init event when plugins were demoted for unsatisfied dependencies. Whatever consumes this stream should look at that field.